Once an admin has granted a missing GitHub repository to a Claude Tag channel, for example after Claude reported that it couldn't reach the repository, the team should retry in a new place. Granting makes the repository available but doesn't clone it into a session on its own. Begin a fresh thread in that channel, with the repository's name in the very first message.